`StopVirtualCamera()` is the function in the Zoom plugin's Windows Send Raw Video example that ends the custom video feed. The plugin is partner-built and lives in anthropics/knowledge-work-plugins. The function asks the Zoom Video SDK for its `IZoomVideoSDKVideoHelper` through `sdk->getVideoHelper()`, and only when that pointer is not null does it call `stopVideo()` on it.

```cpp
void StopVirtualCamera() {
    IZoomVideoSDKVideoHelper* videoHelper = sdk->getVideoHelper();
    if (videoHelper) {
        videoHelper->stopVideo();
    }
}
```